**Q: What's in the `building-blocks` folder of Anthropic's cwc-workshops repo?**

It is a code-along from `anthropics/cwc-workshops`, the GitHub repository that holds materials from Anthropic-run Code with Claude workshops. The folder contains six short programs, one per Claude developer platform feature, in the order the workshop session covers them:

1. Code execution with the Files API (`01_code_execution.py`)
2. Programmatic tool calling (`02_programmatic_tools.py`)
3. Tool search (`03_tool_search.py`)
4. The advisor tool (`04_advisor.py`)
5. Effort (`05_effort.py`)
6. The memory tool with context editing (`06_memory.py`)

These are workshop materials. They are not maintained, and the repository does not accept contributions.